The Zoom Chatbot API, which sends Team Chat messages as a bot, works without a user login because it authenticates with the client_credentials flow. The API Selection Guide in the team-chat skill of the partner-built Zoom plugin (anthropics/knowledge-work-plugins) lists "Chatbot API requires user login" as a misconception. Its sample obtains the bot token from the app's client ID and secret, with no user interaction:

```javascript
const credentials = Buffer.from(`${CLIENT_ID}:${CLIENT_SECRET}`).toString('base64');
const response = await fetch('https://zoom.us/oauth/token', {
  method: 'POST',
  headers: { 'Authorization': `Basic ${credentials}` },
  body: 'grant_type=client_credentials'
});

const { access_token } = await response.json();
```